**Claude Approvals check missing from a pull request**

The **Claude Approvals** check does not appear on every GitHub pull request. Claude Approvals adds the check to the pull requests that it evaluates, and some pull requests carry no such check at all. A draft pull request is one example. Draft status is not the only possible cause, so a missing check can have other explanations too.